**Half-configured mail credentials in self-hosted Managed Agents**

Supplying only one half of the mail credentials causes a settings error on a self-hosted Claude Managed Agents server. With a username but no password, the log reads `mail.username is set and the mail password is not`. With a password but no username, it reads `the CMA_MAIL__PASSWORD environment variable is set and mail.username is not`. Each case has two ways out: add the missing half, or delete the half that is present. The password lives in the `CMA_MAIL__PASSWORD` environment variable, and the username in the `mail.username` setting. A server restart follows the change.